**How many tools does the EULER plugin for Claude have, and which ones deal with accounts and the partner directory?**

EULER, a Claude marketplace plugin for managing a partner program and accessing a Partner Data Lake, lists 24 tools in total. Seven of them concern accounts, partners and the partner directory. Three share the directory prefix: `partner_directory_search`, `partner_directory_manage` and `partner_directory_profiles`. The other four are `list_accounts`, `partners`, `partner_access_diagnosis` and `partner_artifacts`. The remaining 17 tools on the EULER listing have names that refer to referrals, deals, charges, invoices, commissions, partner contacts, portal invitations, flows and quizzes.